**Handling output that doesn't match the schema**

An invoice-processing service has Claude extract vendor, date and amount into a fixed format, then writes each result directly to a ledger database. It uses structured outputs, which supply a schema for the response to match. The developer never planned for a mismatch and is about to adopt a newer model.

On models later than Claude 5.5, a response that uses structured outputs or strict tool calls can, in rare cases, end with a new stop reason: `schema_enforcement_failed`. A stop reason states why a response ended, and this one means that the output didn't match the schema.

Two steps belong before the model switch. The developer adds handling for `schema_enforcement_failed`, for example by keeping that invoice out of the ledger and queuing it for review, and updates the SDK that the service uses to call the Claude API.